A teacher looking at a list of tasks and sorting out which ones a person should handle and which ones AI should handle is dividing work between humans and AI. In the 4D Framework for AI Fluency, taught in Claude Academy's AI Fluency for K-12 Educators course, that decision is called Delegation. It forms one half of the Delegation-Diligence loop, which covers the higher-level question of when AI should be used.